A PreToolUse hook callback in the Python Claude Agent SDK is an async function taking `input_data`, `tool_use_id` and a `HookContext`. It reads `tool_name` and `tool_input` from `input_data`. The Claude Cookbook scheduled repository reviewer blocks a call by returning a `hookSpecificOutput` with `permissionDecision` set to `"deny"` and a reason, and it returns `{}` for calls it does not deny.

```python
from typing import Any
from claude_agent_sdk import HookContext

async def deny(
    input_data: dict[str, Any], tool_use_id: str | None, context: HookContext
) -> dict[str, Any]:
    tool_input = input_data.get("tool_input") or {}
    pattern = tool_input.get("pattern")
    if input_data.get("tool_name") == "Glob" and isinstance(pattern, str) and "{" in pattern:
        return {
            "hookSpecificOutput": {
                "hookEventName": "PreToolUse",
                "permissionDecision": "deny",
                "permissionDecisionReason": f"glob pattern may leave the repository: {pattern}",
            }
        }
    return {}
```